`computer_toolset_20260801` and `browser_toolset_20260801` are the Claude API toolset types for computer use and browser use. Neither entry takes a `name`:

```json
{
  "tools": [{ "type": "computer_toolset_20260801" }]
}
```

```json
{
  "tools": [{ "type": "browser_toolset_20260801" }]
}
```

Both entries offer a `configs` field. On the computer use entry it switches off individual actions, and on the browser use entry it switches off individual member tools, the page-aware and input tools that make up that toolset.